**When the Claude Tag "list targets" call fails, where in the response do I find the exact code, like `api_key_scope_missing`?**

Look at `error.details.error_code` in the response body. For the beta List Bundle Targets endpoint of the Claude API, `GET /v1/organizations/claude_tag/bundles/{bundle_id}/targets`, that field carries the specific code. The endpoint's listed codes are `api_key_scope_missing`, `claude_tag_writes_not_enabled`, `compliance_configuration_restricted` and `organization_level_scoped_api_key_required`, each sent with HTTP status 403. Those four aren't the only possible failures: like any method, this one can also return the Claude API's general HTTP errors, so include a fallback branch for failures that match none of the four codes.